# How to fetch a Go module from another host in a `limited` sandbox

This procedure is for Claude Managed Agents (beta) cloud environments with `limited` networking, when the agent needs a Go module that lives outside the well-known public hosts. The example host is `go.example.com`.

Such modules need extra steps because Go's public services serve them only partly inside the sandbox. `proxy.golang.org` hands back just the versions it already holds in cache. `sum.golang.org`, the checksum service, answers 404, which prevents Go from adding the module to `go.sum`. This affects dependencies as much as modules you request directly, although a version already recorded in `go.sum` needs no lookup.

**Step 1. Allow the host.** Put the module's host in `allowed_hosts`, the environment's list of reachable hosts. When a second host stores the code, include it too. With the Python SDK:

```python
environment = client.beta.environments.create(
    name="go-dev",
    config={
        "type": "cloud",
        "networking": {
            "type": "limited",
            "allowed_hosts": ["go.example.com"],
            "allow_package_managers": True,
        },
    },
)
```

**Step 2. Set `GOPRIVATE` in every session.** Before the fetch, have the agent run this command, using commas to separate multiple hosts:

```bash
go env -w GOPRIVATE=go.example.com
```

**Step 3. Install during the session.** Keep this module out of the environment's `packages` field. Go modules listed there install before the agent has a chance to set `GOPRIVATE` or the related `GONOSUMDB` setting.

Both settings switch off verification of the module against `sum.golang.org`. Apply them only to hosts you trust.